With File checks, part of Inference hooks, an organization's own AI security server gets to decide on certain uploads. When a member uploads a file on claude.ai, the server can allow it or deny it, and that decision comes before the file is stored. As of December 4, 2026, File checks were in beta and were offered to Claude Enterprise organizations. The coverage is described as some files that members upload, so an organization should not assume that every upload passes through its server.